**Same answer length, different bill**

Two requests each generate a 2,000-token summary. The first had a 30,000-token prompt, and its output costs $0.001. The second had a 300,000-token prompt, and its output costs $0.005. Prompt size explains the gap, because Claude Haiku 5.5 charges $0.50 per million output tokens for prompts up to 100,000 tokens and $2.50 per million output tokens for prompts beyond that threshold.